Next month Gareth hands an internal tool to another team, and he wants the code tidy, traceable when it breaks and ready to commit. He is unsure how to end his request so that the expected level of polish is clear.

Anthropic's guide "Scaling agentic coding across your organization" ends its sample REST API prompt for Claude Code with development standards: ESLint configuration with consistent code style, proper error handling throughout the application, comprehensive logging for debugging, clear code comments and documentation, and a Git-ready project with a proper `.gitignore`.

One last sentence sets the overall bar: "Please implement this as a production-ready API that follows Node.js and REST API best practices, with emphasis on security, maintainability, and comprehensive testing." The standards name checkable items, while the closing line states the priorities. Gareth can finish his own prompt in the same two steps.